**"Server-side" means the Claude API trims my conversation for me automatically, right? I just switch it on?**

Not with the `compact-2026-09-04` beta. In this form of server-side compaction, Claude writes the summary, but your code decides when to ask for it and makes the swap. The loop has three steps:

1. After each response, check how large the conversation has become.
2. When it gets close to Claude's context window, send an extra request asking Claude to summarize it.
3. Put the summary that comes back in place of the old messages, and continue the task from there.

Leave a good margin in step 2. Claude reads the entire conversation to produce the summary, so the request has to go out while there is still room in the context window.